A cycling-tour operator produces printed route books, and its developer wants each one back from Claude as a single finished reply, with no live feed of text. She plans to push the output limit far past 20,000 tokens.

The Anthropic Python SDK sets a boundary here. Once `max_tokens`, the cap on tokens generated, rises above roughly 21k, the SDK requires streaming. A plain non-streaming call to the Claude Messages API that asks for as much output as possible therefore stays just under that line:

```python
import anthropic

client = anthropic.Anthropic()
response = client.beta.messages.create(
    model="claude-opus-5-6",
    messages=[{"role": "user", "content": "Write the route book for the Loire tour."}],
    max_tokens=20000,
)
```

For a higher limit she has to stream the request, for example with `client.messages.stream(...)`.